**`distinct_user_count` and `distinct_conversation_count`**

`distinct_user_count` and `distinct_conversation_count` are response fields of the Claude API's beta Get Chat Project Usage endpoint, `GET /v1/organizations/analytics/apps/chat/projects` (Claude Enterprise plan, `read:analytics` scope). In date-range mode, which `starting_date` enables, `distinct_user_count` is recomputed as an exact distinct count over the window and is never a sum of per-day values. `distinct_conversation_count` is a number or null, and it is null on aggregated rows where a distinct count cannot be computed.